Verbosity instructions let a developer adjust how much Claude Opus 4.8 writes. They might be needed if a product depends on a certain style or verbosity of output, because the model sizes responses to its estimate of task complexity. To decrease verbosity, a prompt might include:

```text
Provide concise, focused responses. Skip non-essential context, and keep examples minimal.
```